Looking for a shared beta constant while writing C# against the Claude API? The Anthropic C# SDK does not keep those constants with the beta request and response types in `Anthropic.Models.Beta.Messages`. They are also not among the beta helper utilities in `Anthropic.Helpers.Beta`. They sit one level above the beta message types, in a namespace of their own named `Anthropic.Models.Beta`.

```csharp
using Anthropic.Models.Beta; // constants shared across beta features
```